`RTMS_STOP_REASON` in Zoom RTMS includes values related to Zoom Contact Center (ZCC). According to the RTMS data types reference in the Zoom plugin for Claude (anthropics/knowledge-work-plugins), 21 and 22 mean the Contact Center customer or agent disconnected, and 25 means the ZCC Voice API triggered the stop. The last value, 26, means the queue does not support streaming.

```
21  STOP_BC_CUSTOMER_DISCONNECTED
22  STOP_BC_AGENT_DISCONNECTED
25  STOP_BC_MANUAL_API_TRIGGERED
26  STOP_BC_STREAMING_NOT_SUPPORTED
```